About 1 week of idea generation ends in a Problem Ideation Document, the output of Intuition Pumps (Skill 1). Identifying and managing project risks takes 3-5 days and gives a Risk Assessment Matrix through Risk Assessment (Skill 2). Defining success metrics takes 2-3 days and gives an Impact Assessment Document through Optimization Function (Skill 3). Another 2-3 days, spent deciding what to fix and what to keep flexible, lead to a Parameter Strategy Document through Parameter Strategy (Skill 4). These are the first four of nine skills in the scientific-problem-selection skill of Anthropic's Bio-Research plugin.